# Decision guide: choosing among the productivity listings on Claude Marketplace

Anthropic's November 4, 2026 additions to Claude Marketplace, its collection of partner tools and services for Claude, included four productivity products from Asana, Glean, monday and Zoom. The questions below separate them, using Anthropic's descriptions of each.

**Do people want answers from recent meetings while working inside Claude?**
Consider Zoom Agentic Search. It answers questions inside Claude from the latest meeting summaries, work conversations, documents and connected third-party sources. Results are permission-aware, and teams get them without analyzing raw transcripts or chaining tools together.

**Is company knowledge scattered across many systems?**
Glean connects company knowledge and workflows across systems. Employees use it to find answers and also to complete multi-step tasks across connected apps.

**Does the team want ready-made agents that hand judgment calls back to a person?**
Asana AI Teammates are prebuilt agents that use context from the Asana Work Graph. They help teams handle multi-step work, and decisions that need judgment are routed to the owner. Each Teammate carries its own identity, scoped permissions and audit trail.

**Is the priority to control what AI can access, approve and spend?**
Look at monday agents, which help PMO (project management office), IT, marketing, finance and operations teams control those three things. They work inside projects, boards, docs and meetings, taking the owners and deadlines as context.

Multi-step work appears in the descriptions of both Glean and Asana AI Teammates, so that need alone does not decide between them. Glean's tasks run across connected apps, while Asana's agents rely on the Asana Work Graph for context.